Priya runs finance operations at a logistics company. Each month she asks team leads to estimate how many Claude tokens they consumed, and the totals never add up, partly because some traffic belongs to no seat user. She wants one authoritative figure.

The Claude API's Get Token Usage By Dimension endpoint, `GET /v1/organizations/analytics/usage`, fits this job. It reports an organization's token usage across a date range, broken out by dimensions such as model or product. It includes all usage, whether or not it is attributable to a seat user.

```
GET /v1/organizations/analytics/usage?starting_at=2026-03-01T00:00:00Z&ending_at=2026-04-01T00:00:00Z&group_by[]=product
```

The request needs an API key with the `read:analytics` scope, or an Admin API key. The endpoint is in beta, and it is not available to organizations with HIPAA readiness enabled: their requests return a 400 error.